Claude Opus 5.5 at `high` effort, acting as executor with a Claude Fable 5.1 advisor, scored 90.1% on Anthropic's internal agentic-coding benchmark at $2.92 USD per attempt. That cost is about 2.1 times the executor alone at the same effort, and the score is 1.7 points higher, at the edge of run-to-run noise. The result lands about on Opus 5.5's own effort curve, so the advisor bought roughly what more effort buys. It was the only measured advisor pairing that consulted often.